**Q: I have the ID of one identity provider my org registered with Anthropic for workload identity federation. How do I look up just that one record?**

Call the Claude API's Get Federation Issuer endpoint, which returns a single federation issuer when you give it the issuer's ID. A federation issuer is the record of an external OIDC identity provider registered for your organization. The request is a GET with the ID in the path:

```
GET /v1/organizations/federation_issuers/{federation_issuer_id}
```

Replace `{federation_issuer_id}` with the issuer's ID, which begins with `fdis_`. Authenticate with an OAuth access token that carries the `org:admin` scope, because this endpoint does not accept Admin API keys.